**Minutes: planning a pilot of self-hosted Claude Managed Agents**

*Attending:* platform lead, cluster administrator, owner of the MCP gateway

**1. Access.** The platform lead asked how to obtain the product. Access is requested through the company's Anthropic account team. Anyone who belongs to a Claude Console organization that already has it only needs to sign in to the Claude Console and switch to that organization.

**2. Telling agents apart.** The gateway owner wants a triage agent and a reporting agent to have different permissions. The group chose agent identity. The server signs a short-lived JSON Web Token (JWT) naming the agent and sends it with the agent's MCP calls, and the gateway validates it using public keys that the team publishes. The order was agreed: the gateway learns to accept the tokens first, because calls can fail if an agent sends them sooner.

**3. A token for shell commands.** The reporting agent's commands call an internal metrics service. Agent identity covers MCP calls, so this case uses environment variable credentials, under which the egress gateway fills in the real value and the sandbox sees only a placeholder.

**4. Loading the signing key.** The pilot runs on Kubernetes. The administrator will store the key as a secret:

```bash
kubectl -n cma-server create secret generic cma-agent-identity --from-file=agent-identity/signing-key.pem
```

In the server chart's values file, `server.agentIdentity.secretName` becomes `cma-agent-identity`. The rollout follows the procedure for applying a change to the settings file, which is also used when only settings or key files change.

**Actions.** Platform lead: contact the account team. Gateway owner: configure token acceptance. Administrator: create the secret once the key exists.